**Getting approval rules to apply**

Approval rules that exist only on an unmerged branch have no effect yet, because Claude Approvals looks for policy files on the default branch. To make them count, save the file in the repository's root and merge it into that branch. Two file names are accepted. A file with the `.yaml` extension, `.claude/approvals.yaml`, is read only where no `.yml` version exists, and the standard name is `.claude/approvals.yml`.